**Which settings to copy from repositories to runners**

Proxy and certificate variables like `NODE_EXTRA_CA_CERTS` and `HTTPS_PROXY`, as well as Amazon Bedrock or Google Cloud configuration, may currently live only in a repository's Claude Code settings. Once auto mode's checks run on the server, that location isn't enough for auto mode. Copy the values you trust to the self-hosted runner, remembering they then affect all repositories. One value stays off the runner: the gateway address gets overwritten, so skip `ANTHROPIC_BASE_URL`. Self-hosted environments are in public beta for Team and Enterprise plans.